**Questions and answers: what makes a good set of MCP tools?**

The answers below reflect the Python MCP server guide in Anthropic's mcp-builder skill, in particular its Strategic Design checklist, meant to be reviewed before finalizing a server, and its rules on duplication.

*Is it enough to wrap each API endpoint in a tool?*
No. The checklist item reads "Tools enable complete workflows, not just API endpoint wrappers."

*What should tool names be based on?*
They should reflect natural task subdivisions, the pieces into which the work itself breaks.

*What does the checklist ask of a tool's responses?*
It asks for formats that optimize for agent context efficiency. It also asks for human-readable identifiers, with the qualifier "where appropriate."

*What should an error message do?*
It should guide the agent toward correct usage. One message in the guide's example server, returned for a 404 status, is "Error: Resource not found. Please check the ID is correct."

*Two tools need nearly the same code. Can it be copied?*
The guide says never to copy and paste similar code between tools. Its threshold is low: a developer who notices similar logic being written twice should move it into a function.

*Which operations are singled out for sharing?*
Four are named: pagination, filtering, field selection and formatting. If two tools both page through results, for example, they should use the same paging code.

*Where does authentication go?*
Authentication and authorization logic should be centralized rather than spread across individual tools.